Trimming a template down for an e-commerce returns platform, a developer reaches the list of what his research agent may use. He recognizes the Notion entry, but the line above it has only a type with a date-like suffix, and he suspects that some options were cut off.

Nothing is missing. In the Field monitor quickstart for Claude Managed Agents, that line is the agent toolset, and it is listed with no further settings:

```yaml
tools:
  - type: agent_toolset_20260401
  - type: mcp_toolset
    mcp_server_name: notion
```

The `tools` list in `agent.md` therefore holds two entries. The first is the single key `type: agent_toolset_20260401`, with the digits as part of the identifier. The second is the MCP toolset, which needs `mcp_server_name` to point at the Notion server. To match the template, he keeps both and copies the identifier exactly.